`/celigo-plan-integration` is a slash command in the Celigo plugin for Claude that plans a new Celigo integration from requirements. Those requirements cover the systems, the data, the schedule and the error handling. Its output is a bottom-up build order. The plugin's marketplace listing marks the command as "Design only; creates nothing."

```
/celigo-plan-integration
```